**I'm new to accounting and trying to picture the start of a month-end close. What happens on the first two days in the calendar that Anthropic's finance plugin uses, and who does the work?**

The close-management skill in Anthropic's finance plugin lays out a typical 5-day close calendar, counting from T+1, the first business day after month-end. On T+1, staff accountants and payroll handle cash entries, payroll, accounts payable (AP) accruals, depreciation, prepaid amortization and intercompany posting. On T+2, the revenue accountant, AP/AR and treasury take over. That day covers revenue recognition, the remaining accruals, subledger reconciliations for AR, AP and FA (accounts receivable, accounts payable and fixed assets), and FX revaluation of foreign currency balances.